**Q: Strava plugin for Claude: it's just one "list activities" tool, right?**

No. The Strava listing in the Claude marketplace names eight tools, and `list_activities` is only one of them. The full set, in the order the listing gives them:

- `health`
- `get_athlete_profile`
- `list_activities`
- `get_athlete_zones`
- `get_activity_streams`
- `get_activity_performance`
- `get_club_info`
- `get_gear`

Going by the names, three of the tools concern activities, two concern the athlete (profile and zones), one concerns clubs and one concerns gear, with `health` as the eighth. Six of the eight names begin with `get_`; the two that don't are `health` and `list_activities`.